# Splitting a Job That Exceeds One Context Window on Claude Managed Agents

When a corpus is too large for a model to read at once, it has to be divided and the partial results recombined. Anthropic's internal defect-search benchmark, run on Claude Managed Agents, compares two ways of doing this. Its corpus holds about 22 million tokens of source from 14 public Python packages, cut into 201 parts, with 130 defects planted in it.

**One model, part by part.** A single model runs one session for each part. Every session receives the findings accumulated so far.

**An orchestrator with subagents.** One model, the orchestrator, delegates each part to another agent, the subagent. The benchmark used multiagent orchestration in Claude Managed Agents, the `multiagent_20261001` type. The subagent was one predefined agent, called once for each part, with as many as 25 calls running at a time. Inline agents and dynamic workflows were both switched off.

Either arrangement closed with an additional session that had no subagents and assembled the findings.

Effort, a setting that trades cost for intelligence, was assigned by role. The orchestrator (Claude Fable 5.2, Claude Fable 5.1, or Claude Opus 5.5) ran at `high`, while the subagent kept the default effort of its own model. That default is not the same everywhere: it was `high` for Claude Sonnet 5.5 and `medium` for Claude Haiku 5.5. A comparison of those two models as subagents is therefore also a comparison of two effort levels.

Thinking was left at the Claude Managed Agents default in every configuration. Under that default thinking is on, and the model chooses when to think.